**`Authorization: null` has two jobs in the TypeScript SDK v1**

`Authorization: null`, placed in `defaultHeaders` of the Anthropic TypeScript client (v1, Claude API version `2026-10-21`), first keeps the key from also going out in `Authorization` when you set `X-Api-Key` yourself:

```typescript
const client = new Anthropic({
  apiKey,
  defaultHeaders: { "X-Api-Key": apiKey, Authorization: null }
});
```

Its second job is to declare that the client has no credential because a proxy adds one. v0 allowed `"X-Api-Key": null` for that too, but v1 accepts nothing except `Authorization: null`.